"Add role" is the button in Organization settings > Roles that starts a new custom role on a Claude Enterprise plan. After clicking it, the admin enters a name, such as "Developer," "Standard Access," or "Restricted," and selects the groups to assign. Next come capabilities, toggled individually or granted with "All capabilities" or "All generally available," followed by admin permissions, connectors and models. Clicking "Save role" finishes the process. Owners, Primary Owners, and custom roles with the Identity & Access permission set to "Can manage" can manage custom roles.